**Output that shows up after a job was reported finished**

Background work sometimes emits a trailing message after your application has already told Claude the outcome. Discard it; don't build another `tool_result` for that `tool_use_id`. On the Claude Messages API, async tools let a call collect updates while it is marked `running`, and the sequence stops at the block that closes the call. That block is the final result, and the application sends nothing for the call beyond it.